`CMA_INFERENCE__MODEL_FALLBACK` is the environment variable for `inference.model_fallback`, an `anthropic`-only setting of a self-hosted Claude Managed Agents server. At its default of `true`, model calls ask for server-side fallback by carrying a `fallbacks` field and this header:

```
anthropic-beta: server-side-fallback-2026-07-01
```

A proxy named in `ANTHROPIC_BASE_URL` might reject either addition. When the proxy's answer is a `400` or a `422`, the server sends the call again without the field and the header.